**Q: I assume in-house lawyers will adopt any AI tool once the output is good enough. Isn't that the lesson of Wordsmith's story?**

No, output quality was only part of it. Anthropic's case study of Wordsmith, which builds AI legal technology for in-house legal teams, says data privacy concerns created additional barriers, especially in the European Union. Legal teams needed absolute clarity on data handling, jurisdiction controls, and the ability to provide detailed security documentation to their own clients. The case study states that without these guarantees, adoption remained impossible regardless of technical capabilities. Wordsmith's AWS Bedrock integration for Claude gave it ephemeral data handling and jurisdiction locking.